Both the type and the name in a text editor tool declaration change when a project goes from Claude Opus 4.1 to Claude Opus 5.6. A Python declaration such as `tools = [{"type": "text_editor_20250124", "name": "str_replace_editor"}]` has to be rewritten, and code built around the `undo_edit` command should be deleted. Claude Opus 5.6 accepts a single version of the tool, and it is declared like this:

```python
tools = [{"type": "text_editor_20250728", "name": "str_replace_based_edit_tool"}]
```